Redirect URIs are not part of the setup for the Google OAuth client that Claude Desktop on third-party inference uses with Google's remote MCP servers. That client is created with the **Desktop app** application type, and Desktop-app clients accept loopback redirects automatically. An admin creating it in the Google Cloud Console therefore adds no redirect URI and only copies the Client ID and Client secret.